An agricultural co-op's app is halfway through a long harvest-season report when claude-opus-5 refuses to continue. The developer wants a second model to carry the same turn forward.

Resumable Messages, in beta on the Claude API with the header `resumption-2026-10-08`, might allow this. If the request enabled it and `stop_details.resumption.type` is `available_on_other_model`, the app retries within 5 minutes with the token in `resumption.token`, a model that a fallback credit retry allows, and no `fallbacks`.

For a takeover, `messages` must end in all the complete blocks of the turn, including those of the refused response. The reply opens with a `fallback` block, and the app adds its `content` to the same `assistant` message. The new model sees refused text only if a tool result follows that text. It starts other text again after the `fallback` block, so the earlier copy leaves the display but stays in `messages`.